An engineering director is about to sign off on a conveyor drive choice. The favored option leads narrowly, and she suspects that a slightly different weight on cost would change the answer. Her engineer, short on time, would rather skip that check.

The `trade-study-report` skill in Claude for Manufacturing tells Claude to run a sensitivity analysis every time and never to treat it as optional. A sensitivity analysis varies the criteria weights across a plausible range. The skill reports where the winner flips, which criterion the decision actually rests on, and whether an option never wins under any plausible weighting. Its stated reason is that "a recommendation with no sensitivity check is a spreadsheet, not a decision." Weights are subjective, since somebody chose them, so the memo she receives includes the sensitivity finding alongside the recommendation.